An automated test written by Dawit, a QA engineer, submits a small group of requests to Claude, calls them off, and asserts that at least one was stopped. The test sometimes fails with a count of zero.

His assertion is too strict for the Claude API's Message Batches API. Canceling a Message Batch through the beta endpoint `POST /v1/messages/batches/{message_batch_id}/cancel` may leave no canceled requests at all if the requests were non-interruptible. The batch goes into the `canceling` state, and the system may finish in-progress, non-interruptible requests before it finalizes the cancellation. Dawit should let the test accept `0` in the `canceled` field of `request_counts`, since that value is a possible outcome of a cancellation.